The chief medical officer of a multi-hospital network wants evidence that AI-assisted chart review has held up at real volume before she considers it for surgical cases. Anthropic's April 8, 2026 article on Carta Healthcare reports one such result. At one large health system, Lighthouse, Carta Healthcare's platform that uses Claude to turn patient records into registry-ready data, processed over 22,000 surgical cases annually across 14 hospitals. Inter-rater reliability reached 98-99%. The article identifies inter-rater reliability as the industry's standard measure of abstraction accuracy, where abstraction is the conversion of charts into standardized data for clinical registries. The figures give her both a volume and an accuracy measure. They describe a single health system, whereas Carta Healthcare supported more than 125 hospitals at the time, so she treats them as one system's results.